**`triple_click` (Claude API computer toolset)**

`triple_click` is a member tool of the computer toolset in the Claude API's beta Messages reference. It triple-clicks the left mouse button at a specified (x, y) pixel coordinate. If `coordinate` is omitted, the three clicks happen at the current cursor position instead. Its input type is `BetaComputerTripleClickInput`, and calls to it appear as `BetaComputerTripleClickToolUseBlock` objects with this shape:

```
type: "tool_use"
id: string
input: BetaComputerTripleClickInput
name: "triple_click"
toolset_name: "computer"
caller: optional BetaToolUseCaller
```